The second half of the recommended coverage prompt for Claude Opus 4.8 code review states a priority and requests two labels:

```text
Your goal here is coverage: it is better to surface a finding that later gets filtered out than to silently drop a real bug. For each finding, include your confidence level and an estimated severity so a downstream filter can rank them.
```

The priority favors over-reporting to losing a real bug. The labels, confidence level and estimated severity, give a downstream filter the values it needs for ranking.